**The 10-minute wait for EFS customer-owned storage**

Ten minutes after the first new object lands in your bucket is the point until which a workspace should send nothing but test requests free of sensitive data. The wait exists because the change reaches Anthropic's servers at different times. Before it applies, a workspace that previously had no safety data bucket might have its Sealed Safety Data placed in Anthropic-managed storage. This delay follows attaching a customer-owned storage bucket to a workspace in the Enterprise Frontier Safeguards (EFS) beta.